Which saved requests actually exercise the reasoning check? The developer of a bike-repair advice app on Claude Opus 5.5 sorts his captures and finds many that could never fail.

Preserved thinking on the Claude API compares each replayed `thinking` block's `signature` with the system prompt, tools and messages sent before it. A request gives that check nothing to verify in three cases:

- It is the first request of a conversation, which replays no thinking by definition.
- An adaptive-thinking model answered an earlier short turn with no thinking block at all, leaving none to send back.
- The harness strips thinking before sending.

Requests like these pass regardless of how the history was handled. He should count the `thinking` blocks in the captured assistant turns, confirm that his code sends them back, and build the test from conversations where later requests carry them.